Whether `mount_path` is present decides where a file resource lands in a Claude Managed Agents (beta) sandbox. With the field, the file goes to that path under `/mnt/session/uploads/`. Without it, the location defaults to `/mnt/session/uploads/<file_id>`. In this Python list, the first file is placed at `/mnt/session/uploads/data.csv` and the second follows the default pattern:

```python
resources = [
    {"type": "file", "file_id": "file_abc123", "mount_path": "/data.csv"},
    {"type": "file", "file_id": "file_def456"},
]
```